**Two first results with the same words and different effects**

Compare two replies to a slow tool call on the Claude Messages API, both with the `content` "Started, output to follow." One block has no `status` field. The API reads it as final, so nothing more can be sent for that call. The other block leaves the call open for further `tool_result` blocks later on. The wording plays no part in the difference, and neither `completed` nor `failed` would have kept the call open. The second block carries `status: "running"`, the one value that makes a call async.